**Q: I want per-run stats for foreground subagents in Claude Code: duration, tool calls, output. What can a hook get after the run?**

Use a `PostToolUse` hook on the `Agent` tool. When a foreground call completes, `tool_response` holds:

- `status`: `"completed"`
- `agentId`: the run's identifier
- `content`: the final text blocks, or a short hand-back note when the report goes through the `SubagentHandback` tool
- `resolvedModel`: the model the subagent started on
- `modelsUsed`: models in order, set only after a mid-run swap
- `totalDurationMs`: wall-clock duration
- `totalToolUseCount`: tool calls made, excluding `SubagentHandback`
- `totalTokens` and `usage`: token figures

The two token fields cover only the subagent's final API request, so don't record them as whole-run totals.